When a script has to see every member, invite or workspace of an Anthropic organization, the choice of client decides who writes the paging logic for the Claude Admin API. With curl the caller writes it: a request like `GET /v1/organizations/users?limit=10` delivers a single page, and further pages are reached through cursor pagination. An SDK removes that work. Python, TypeScript, C#, Go, Java, Ruby and Rust can all request further pages automatically, as can PHP from version 0.55.0. SDK releases from August 26, 2026 on include the Admin API, under `client.beta.organization` in Python spelling.